A board member at a manufacturing firm asks why phishing detection that gets patched every few weeks is no longer enough. Anthropic's case study on Doppel, a platform against social engineering attacks, gives the reason: AI has raised the pace. Attackers can now create phishing pages, lookalike domains and voice clones in minutes, and they can run them across email, SMS, phone and social media at once. Rahul Madduluri, Co-founder and CTO of Doppel, says in the case study: "A defense that depends on someone investigating each miss and patching detection weeks later can't keep up with that." He adds, "Our systems need to evolve at the rate attackers do." Doppel's response was a self-healing system, built with Claude, that learns from real-world email threats.